**Q: A colleague told me every custom MCP server in Claude Tag needs a plugin. Ours only takes an API key. Do I really have to build one?**

You don't. Claude Tag's **MCP Connector** credential type connects a remote MCP server with no plugin, using either a sign-in, where an admin signs in once and Claude acts as that account, or fixed headers, where Claude sends a key or token in a request header. Your API key fits the fixed-headers option. A plugin is the route when the server needs a credential type other than those two, for example **OAuth 2.0 client credentials**. In that setup, the plugin declares the server and a custom connector holds the credential.